Anthropic has told the maker of a translation-management tool that its end customers apply for zero data retention (ZDR) from the Verification Portal enrollment link. The backend developer has been treating the link as a thing for security programs only and planned to handle ZDR the same way as any other program.

For platforms that Anthropic has told so, the enrollment link created for an end customer's user profile is where that customer applies for ZDR. This holds only when Anthropic has said it to the platform; a developer shouldn't assume it. ZDR has its own conditions and its own status field, so it needs separate handling in the tool. Before giving zero data retention to an end customer who applied for it, the platform checks that the customer's data retention exemption is `active`.